# Decision Guide: Scopes and Token Storage for a Zoom App

A developer setting up OAuth for a Zoom App has to decide which permissions to request and where to keep the resulting tokens. The Zoom Apps SDK OAuth reference, in the partner-built Zoom plugin of Anthropic's knowledge-work-plugins repository, gives options for both.

## Which scopes match the app's work?

A scope names a permission granted to the app. Four appear under the heading "Required Scopes":

- If the app provides in-meeting functionality, the scope is `zoomapp:inmeeting`, which the reference calls the most common.
- If it reads the user's profile, the scope is `user:read`.
- If it reads meeting details, the scope is `meeting:read`.
- If it creates or modifies meetings, the scope is `meeting:write`.

## Where do the tokens live?

The choice follows how the app is deployed:

- Production servers running as multiple instances are matched with Redis.
- A simple app on a single server can use a session cookie.
- A serverless app on Firebase is matched with Firestore.
- A complex app with user accounts is matched with an encrypted database.

## What will the store have to update?

Stored tokens change over time. Access tokens expire in 1 hour, and the app renews them by posting to `https://zoom.us/oauth/token` with `grant_type=refresh_token`, the current `refresh_token` and a Basic header built from the client ID and client secret. Refresh tokens are single-use. Every refresh hands back a new `refresh_token`, so the value kept in Redis, a session cookie, Firestore or a database has to be replaced each time.